`environment_setup.md` is a reference file in the scvi-tools skill of Anthropic's Bio-Research plugin. It sits in the GitHub repository anthropics/knowledge-work-plugins at `bio-research/skills/scvi-tools/references/environment_setup.md`. The file covers installation and environment configuration for scvi-tools: four installation options, GPU configuration, fixes for common errors, Jupyter setup, package versions and the API changes between scvi-tools 0.x and 1.x.